**New memories fail while edits still succeed**

A Claude Managed Agents memory store (beta) can reach a state in which existing memories read and update normally but nothing new can be added. Creation requests to `POST /v1/memory_stores/{memory_store_id}/memories` fail, and the agent's attempts to write files to unmapped paths fail too. This is how a full store behaves after it has hit its 10,000-memory limit, a cap that applies to each store individually.